After several tries, e-commerce analyst Fatima has a long prompt that makes Claude in Chrome pull exactly the dashboard metrics she needs. She keeps it in a notes app and pastes it in every time.

A shortcut replaces the note. In Claude in Chrome, a shortcut is a saved workflow that can be run again. Fatima saves hers by clicking the shortcut icon below the successful prompt.

There are two ways to run it afterwards. She can set a schedule for when the workflow should run next, which suits her regular weekly report. She can also trigger it manually by typing "/" and selecting the shortcut, which is handy when her manager asks for fresh numbers in the middle of the week.